**Q: Just getting started. Which Claude models work with the SDK feature that retries a refused request on another model?**

A: That feature is client-side refusal fallback, a beta middleware in the Claude SDKs, and it supports twelve models:

- Opus: `claude-opus-5`, `claude-opus-5-5`, `claude-opus-5-6`
- Sonnet: `claude-sonnet-5-5`, `claude-sonnet-5-6`
- Haiku: `claude-haiku-5-5`
- Fable: `claude-fable-5`, `claude-fable-5-1`, `claude-fable-5-2`
- Mythos: `claude-mythos-5`, `claude-mythos-5-1`, `claude-mythos-5-2`

Don't read this as a limit on the fallback list that you give the middleware. That list can name any model, though one outside the permitted fallback models answers at the normal price with no credit.